After a Claude Enterprise organization deletes a Plugin's organization-wide installation setting through the Claude API, the 200 response looks like this:

```json
{"plugin_id": "plugin_01JyHfbRkZvD1gW7oTqXc3Ne", "target": {"type": "organization"}, "type": "plugin_installation_setting_deleted"}
```

No ID for the setting appears. The confirmation identifies what was removed through `plugin_id` and `target`, and `type` always has the value `plugin_installation_setting_deleted`. This response of the Remove Plugin Installation Setting endpoint is a `BetaDeletedPluginInstallationSetting` object.